Slow regressions in an analytics agent can slip past any one CI run, and spotting them takes a history of results over time. Anthropic's data team builds that history by writing each eval run to a warehouse table with six fields: skill version, git SHA, model ID, per-assertion pass/fail, token count and wall-clock time. Checking whether a change helped then means running a query. In "How Anthropic enables self-service data analytics with Claude" (June 3, 2026), the team describes this as treating eval results like telemetry instead of test logs.